Claude Duet, the Anthropic app in which Claude works as a proactive agent, has its actions approved by Anthropic's auto mode classifier. The classifier is a safeguard against steps that the user didn't ask for. Anthropic says it is the same safeguard that protects Claude and Claude Code from taking such steps.